A front-end developer at a fitness startup is in a hurry and considers creating the login tokens for shared browsing right in the browser. He also has two private strings from Zoom and isn't sure which one the signature needs.

The get-started guide for the Zoom Cobrowse SDK, in the Zoom plugin for Claude, answers both points. A JSON Web Token (JWT) is signed with the SDK Secret, not the API Secret:

```javascript
HMACSHA256(
  base64UrlEncode(header) + '.' + base64UrlEncode(payload),
  ZOOM_SDK_SECRET
);
```

The header and payload are each base64url-encoded, joined with a dot, and passed to `HMACSHA256` along with the SDK Secret.

The guide marks the second point as critical: JWT signing must happen server-side to protect the SDK Secret. His browser plan is therefore out, and he needs a token server. The API Secret has a different job, optional REST API authentication.